**Q: I'm copying the evaluation method from Anthropic's cost optimization cookbook. It tests all the savings techniques stacked together, right, so the numbers already include interactions?**

No. The Claude Cookbook's "Cost Optimization on the Claude API" notebook (August 9, 2026) evaluates each cost lever in isolation, for simplicity. A lever is one technique, such as an explicit system cache breakpoint, tool search deferral, the code execution tool or context editing. Each one is added alone to the frontier configuration (Sonnet, medium effort, prompt caching) and scored on the eval.

The notebook itself notes the limit of this approach: a true multivariate sweep would test every combination of levers, in case two particular levers compound one another. Its lever rows therefore don't tell you what a stack of several would cost or score.